**AskUserQuestion and interactive wizards**

AskUserQuestion, the tool that lets a Claude Code slash command ask the user questions with described options, turns commands into interactive wizards. That is the conclusion of the interactive-commands reference in the command-development skill of Anthropic's plugin-dev plugin, which says that with the tool, "commands become interactive wizards that guide users through complex decisions while maintaining the clarity that simple arguments provide for straightforward inputs." Arguments therefore keep their place alongside the questions.